**Authentication for scan-plugins**

The `scan-plugins` action in anthropics/claude-plugins-community accepts two kinds of Anthropic authentication: a static key passed as `anthropic-api-key`, or Workload Identity Federation inputs such as `anthropic-federation-rule-id`. A workflow should set one or the other, not both. The static key form reads from a repository secret:

```yaml
        with:
          anthropic-api-key: ${{ secrets.ANTHROPIC_API_KEY }}
```

When `anthropic-api-key` and `anthropic-federation-rule-id` are both unset, the scan is skipped as a graceful no-op. Each of the two inputs defaults to an empty string.